With a single AWS account to enroll and the authority to accept Anthropic's terms, the technical lead of a sheet-music arranging service would rather apply for no-retention processing in a browser than install anything.

The Amazon Bedrock console covers this request for zero data retention (ZDR) for end customers. Sign in to the AWS account, open **Trusted access programs**, and click **Request access** on the **Zero Data Retention for Platforms** card. Click **Generate token**, copy the application token, and click **Continue to Anthropic**. AWS opens the Anthropic Verification Portal, where you paste the token when asked and click **Continue**. From the moment the portal opens, there are 10 minutes to link the account.

Switch to the AWS CLI if the page doesn't show the program, the **Request access** button, or the **Opt in** button later on. The CLI also suits many accounts, or an admin who is someone else.